Changing the model ID in a working fast mode call can turn a success into a failure. Fast mode on Claude Platform exists only for certain models, and sending `speed: "fast"` to any model that lacks it produces an error. One exception is Claude Opus 4.6, which accepts the request and runs at standard speed when the `fast-mode-2026-02-01` beta header is included, although Claude Models on Google Cloud (Anthropic managed) still rejects it with a `400`. Confirmation that a supported model really ran at fast speed is the value `"fast"` in the response's `usage.speed` field.